**Q: I thought MCP servers running on the user's machine couldn't pop up a form mid-tool-call in Claude Desktop on 3P. Is that still true? My first test errored out.**

It depends on the version. In Claude Desktop 20.12914.0 or later, a local (`stdio`) server deployed through `managedMcpServers` can show the user a form with a question while Claude is calling one of its tools.

Your error may be the expected behavior: the first such call after the app starts still fails, and Claude is told to make the call again. Later sessions start their own process of the server, and if that second process quits as it starts, forms keep failing.